**Pairing each prompt tweak with a question**

For an agent in anthropics/agent-sdk-workshop, a suggested edit to the agent's instructions comes with something to observe afterwards. The author names one specific thing to adjust and follows it with a question, such as what changes or whether being explicit helps. The repository's agent README template collects these pairs of adjustment and question in a bulleted list under the subheading "The system prompt", which sits within "What to tinker with".